**`image` blocks with a base64 source in a Claude API tool result**

An `image` block placed in the `content` list of a `tool_result` delivers a picture from your tool to Claude. Its `source` object gives the `type` (`base64` here), the `media_type`, and the encoded `data`, and it can share the list with `text` blocks:

```json
{
  "type": "tool_result",
  "tool_use_id": "toolu_01A09q90qw90lq917835lq9",
  "content": [
    { "type": "text", "text": "15 degrees" },
    {
      "type": "image",
      "source": {
        "type": "base64",
        "media_type": "image/jpeg",
        "data": "/9j/4AAQSkZJRg..."
      }
    }
  ]
}
```